Someone who has HTML and wants a link to pass along to other people can find a plugin for that purpose in the Claude marketplace. According to its listing, the user uploads the HTML and receives a link that can be shared. The plugin is called ShipStatic, it is made by a developer of the same name, and the marketplace marks it "Anthropic verified". Its page is at https://claude.com/marketplace/plugins/shipstatic.